# Questions about easily confused Claude Tag terms

Claude Tag is the second generation of the Claude app in Slack. Several of its terms sit close to other terms.

**Is a scope the same as a session?**
No. A scope is a level that Claude's settings can target, and three exist: all of Slack (the **Slack** page, which is the organization-wide root), one Slack workspace, or one public or private channel. A session is the unit of work behind one conversation.

**Does each person in a thread get a separate session?**
A Slack thread is bound to a single persistent session. Whoever in the channel replies in the thread continues that same session.

**Is a channel's session one of its thread sessions?**
It is distinct from all of them. Where Claude works at a channel's top level, outside threads, the channel itself carries one session in addition to those of its threads.

**Are Claude Tag routines the routines from Claude Code?**
They are separate features. The Claude Code feature once named routines is now called cloud scheduled tasks, and those tasks run under an individual user's account. Claude Tag routines, which are scheduled or run-once tasks, run under the agent identity, meaning the service accounts that Claude acts with.

**Is a self-hosted Agent Proxy the same thing as Agent Proxy?**
The names overlap, but the two are separate. Agent Proxy, the network layer that injects credentials into Claude's outbound requests, is run by Anthropic for Anthropic-hosted environments. A self-hosted Agent Proxy is one that you operate inside your own network, where it carries outbound traffic for sessions in a self-hosted environment.